**When are Allowed API paths required, and how many can I list?**

*Do I always need Allowed API paths on a Claude Tag authorization server connection? And is there a cap?*

You need them only when one of the allowed hosts covers the token endpoint's host. If your APIs sit on other hosts, the list isn't needed.

When you do fill in **Allowed API paths** for federated agent access, the list holds 1 to 32 paths. Each path starts with `/`, doesn't end with `/`, and is at most 256 characters. None may overlap the token endpoint's folder. With an endpoint of `https://auth.example.com/oauth2/token`, `/api/v1` works, `/api/v1/` fails because of the trailing slash, and `/oauth2` overlaps the endpoint's folder.